An office administrator keeps a short inventory of the add-ons her colleagues use with Claude, and for each one she records the operations it offers. A coworker has asked about the plugin that searches and books Accor hotels, and she needs the exact names for her sheet.

That plugin is ALL Accor, and its page in the Claude marketplace has a "Tools" heading that lists three entries:

```
search_best_hotel_rates
search_hotel_by_name
get_hotel_offers
```

Two of the names begin with `search_`: `search_best_hotel_rates` and `search_hotel_by_name`. The third, `get_hotel_offers`, begins with `get_`. All three are written in lowercase with underscores between the words. The administrator can enter ALL Accor in her inventory with a tool count of three and copy the names as they appear above.